Thinking block clearing is incompatible with turning off thinking on the Claude Messages API. A request that uses thinking block clearing while thinking is off returns a 400 error. Thinking is off when `thinking.type` holds the off value that the model accepts, for instance `"disabled"` on Claude Haiku 5.5 or `"between_tools"` on Claude Sonnet 5.5. Remove thinking block clearing from such a request, or leave thinking on.